**Q: Third batch for the same turn. Which earlier output goes in the request?**

A Claude turn using Resumable Messages has paused twice in Message Batches. I assumed the token carried everything, or that at most I'd attach the latest response.

**A:** Neither assumption holds. Claude needs its earlier output in order to continue, so the token travels with that output. Under Resumable Messages (beta, header `resumption-2026-10-08`), the resuming batch request must close with a single `assistant` message. Fill it with the `content` blocks (`Content` in C# and Go) from every response in the turn. After two pauses, that means the blocks of both responses combined in one message, not two separate `assistant` messages. There is one exception: when the turn hasn't completed any block yet, you add no message at all.